Ken maintains a small script that launches Claude Code sessions on his company's servers and trades each session's token for an internal credential. He asks whether his setup justifies departing from the default sign-up path.

It does. A Claude Code self-hosted runner normally registers through the self-hosted Agent Proxy and should register directly with Anthropic only when needed, such as when:

- you strip the `Authorization` header;
- the runner itself can't reach the proxy, or only a wrapper script trusts the proxy's certificate authorities (CAs);
- a wrapper script, lifecycle hook, or service verifies, decodes, or exchanges the session token, checks its format, or sends it to the Anthropic API directly;
- sessions start a runner of their own.

Ken's script exchanges the token, so the third case applies. The cost is that the runner needs direct API access, which lets sessions reach the Anthropic API without the proxy.